**Does the cache recover on the next request?**

Whether a cache break is paid once or again depends on the kind of change. Anthropic checked the follow-up request in October 2026 on the Claude Messages API with Claude Haiku 5.5, Claude Sonnet 5.5, Claude Opus 5.5 and Claude Fable 5.1. Reads of the new prefix followed 25 tokens added to the system prompt's end, a top-level effort change, and a mid-conversation system message. The whole prompt was written to the cache once more when the follow-up carried a new status line at the front of the system prompt.